**Q: After moving from `Anthropic` to `AsyncAnthropic`, my raw-response code stopped giving me a message when I call `.parse()`. What changed? And where is the underlying HTTP object?**

The return type changed. In the Anthropic Python SDK, methods called through `.with_raw_response`, the property that exposes the raw HTTP response, return an `APIResponse` on the synchronous client. On the async client they return an `AsyncAPIResponse`, and four of its methods must be awaited: `.parse()`, `.read()`, `.text()`, and `.json()`.

```python
response = await client.messages.with_raw_response.create(
    model="claude-opus-5-6",
    max_tokens=1024,
    messages=[{"role": "user", "content": "Hello, Claude"}],
)
message = await response.parse()
```

As for the underlying object, an `APIResponse` holds the `httpx2.Response` in its `.http_response` attribute. The SDK sends its requests with `httpx2`, an API-compatible fork of `httpx`.